Two ideas are on a designer's board for a quiz app in Zoom. One replaces the grid of faces with a game-show stage. The other puts a score badge over each player's own video. He wants to know whether these are the same mode.

They are separate running contexts, the surfaces in which a Zoom App is loaded. The Zoom Apps SDK reference in the partner-built Zoom plugin, from Anthropic's knowledge-work-plugins repository, calls `inImmersive` and `inCamera` the Layers API contexts, in which the app has taken over video rendering. `inImmersive` is a full-screen custom layout that replaces gallery view, and it comes after `runRenderingContext`, so it suits the stage. `inCamera` is an overlay on the user's camera feed, which suits the badge. Meeting APIs are limited in both, and in `inCamera` the Layers APIs are camera only.